**Question:** I tapped "Get Pro plan" in Claude on my Android phone. Am I subscribed now, or is there more to do?

**Answer:** One step remains. After you tap "Get Pro plan" in Claude for Android, follow the payment instructions to complete the in-app purchase; that is the final part of signing up for Claude Pro. It is the same ending whichever way you arrived, whether you went through "Upgrade" on the "Want more Claude?" card and picked monthly or annual billing, or tapped the "Get Pro plan" button on a "Claude Pro" card in Settings.